The function signature of the wrapper around the Claude call is the starting point for deploying a ticket routing prompt. In Anthropic's Python example, it accepts one string, `ticket_contents`, and gives back two values, `summary` and `intent`. There is one exception: where Claude replaces an existing automation that uses traditional ML, the wrapper should follow that automation's signature instead.

```python
def classify_support_request(ticket_contents):
    ...
    return summary, intent
```